Automatic caching changes how the cache breakpoint is placed in a Claude Messages API request, and it leaves the rules of prompt caching intact. It shares its underlying infrastructure with explicit breakpoints (`cache_control` on content blocks), so a top-level `cache_control` field is subject to identical pricing and minimum token thresholds. Context ordering still runs `tools`, `system`, then `messages`. The lookback window, the number of positions checked for an earlier cache entry, remains 20 blocks.